On a kitchen renovation, the site foreman wants to break "Install cabinets" into smaller jobs in Asana, and to link it to the plumbing job that it depends on.

The Asana endpoint reference in the asana-api skill (part of Anthropic's claude-tag-plugins repository) covers both needs. A smaller job under a task is a subtask, created with `POST /tasks/{task_gid}/subtasks`. The body's `data` holds `name` and other fields, and the new subtask inherits the parent's workspace.

```json
{"data": {"name": "Level the base units"}}
```

Links between tasks are dependencies. He sets them with `POST /tasks/{task_gid}/addDependencies`, whose body `data` carries `dependencies` as task gids, the string identifiers that Asana gives its objects. From the other direction, `addDependents` takes `dependents`, also as task gids. If the plan changes, `removeDependencies` and `removeDependents` are the counterparts that undo each link.